`workspaceVmIpv6Enabled` is a boolean key of Claude Desktop on 3P, available since version 1.52386.0 and shown as Enable IPv6 in the workspace VM. It gives the workspace VM an IPv6 address so that Claude's tools can reach IPv6-only hosts through the device. The key works on macOS and Windows only, and IPv6 functions in the VM only where the device's own IPv6 works.